**Q: Nobody touched our prompt wording, yet the Claude API cache stopped matching. What kinds of tiny things can do that?**

Look for bytes that vary without anyone editing prose. Three typical causes:

- **A timestamp** inserted into the prompt, which differs between requests.
- **Reordered JSON keys**, where the same data is serialized in a different order.
- **A different tool** in the `tools` list.

The cache key comes from the exact bytes of the rendered prompt up to each `cache_control` breakpoint, so equivalent meaning doesn't count as a match. Each of these differences invalidates the cache from the point of the change onward. Position decides the damage: `tools` renders before `system` and `messages`, so a changed tool list affects the breakpoints in both.